**`--file report.pdf` or `--file @report.pdf`?**

*Uploading to the Claude API with `ant`. Which form?*

Use the bare path:

```sh
ant files upload --file ./report.pdf
```

A flag in Anthropic's `ant` CLI that natively takes a file path, like `--file` on `files upload`, already expects a path, so it is given one with no `@` prefix. The `@path` syntax has a different job: it tells `ant` to replace a string with a file's contents inside a stdin body or a structured flag value, as in `data: "@./scan.pdf"` within a `--message` argument.